`tolerations` and `nodeSelector` are the values that the Helm chart for the Claude Enterprise MCP tunnel stack provides for tainted nodes. `tolerations` is the value to set so that the chart's pods can run on those nodes. `nodeSelector` does a different job, which is keeping the pods on those nodes. Both are set in the install's `values.yaml`.